Priya runs operations for a small architecture studio and spends much of her week in meetings. An automated notetaker already records them, but when she works in Claude she has to open another tab and hunt for what was decided. She wants the record of those meetings available in the same place where she writes.

Read AI addresses this. It is an AI meeting notetaker and meeting intelligence platform, and it appears in the Claude marketplace under the title "Read AI – AI Meeting Notes, Transcripts & Summaries". It brings four kinds of material directly into Claude: meeting notes, transcripts, summaries and action items. Priya can find it at claude.com/marketplace/plugins/read-ai, where the listing offers an "Add to Claude" link. She needs a Read AI account to use it.